A Claude Tag Bundle gives Claude access to GitHub repositories wherever it is attached in Slack, and its repository lists can be managed from an organization's own systems. There is an exception: some Bundles change only in claude.ai. The Claude Tag API, which is in beta and available to Claude Enterprise organizations only, can't change them. Edits to such a Bundle are made by opening it in claude.ai.